**We're about to rename our live Linked billing app. While Anthropic reviews that, who can sign up, and do existing customers get forced down to a $50 limit?**

From the time the change goes to review until Anthropic approves it, **Who can link** reverts to **Test users only** for your Linked billing app (Claude Platform OAuth, beta). The Claude Console shows the **Test users** list again, with the same people it held before, and you can add or remove names.

Organizations that are already linked keep whatever monthly spend cap setting they have, including a cap above $50 USD or no cap at all. If your organization has invoiced billing, a change to the live app starts no review.